**Do I have to rewrite my .claude folder to make a plugin?**

*Over the months I've collected skills, a couple of agents and some hooks in my project's `.claude/` directory. I'd like to package them as a Claude Code plugin, but I dread redoing everything in some new format.*

No rewrite is needed. Skills, agents and hooks that live under a project's `.claude/` directory can be moved into a Claude Code plugin as they are.

Pay attention to where you run the conversion commands. Work from the project root, meaning the directory that contains `.claude/`, because copy commands like this one use paths relative to it:

```bash
cp -r .claude/skills my-plugin/
```

You create the plugin directory alongside `.claude/` for the conversion, but it isn't tied to that spot. Afterwards you can move the plugin anywhere.